**Review comments on a draft onboarding runbook for ZDR applicants**

This draft comes from a Claude API vendor whose customers ("end customers") apply to Anthropic for zero data retention (ZDR) on Covered Models. It runs once per end customer.

```text
1. Any customer who asks for ZDR is enrolled.
2. Create the user profile with access_type = passthrough.
3. Create the enrollment link and email it to our usual contact.
4. On a 404, create a new user profile and try again.
```

**Line 1.** Add a screen. Refer a customer only if it needs ZDR and is likely to qualify: an established company that Anthropic can verify from public records, holding a direct agreement with us, and using our product for its own internal business use.

**Line 2.** The value must be `application`, which is the default. A `passthrough` profile describes a company that buys API access from us, and that company can't get ZDR through this application. The field is spelled `accessType` in Java and PHP, `AccessType` in C# and Go, and `--access-type` in the CLI. A step is also missing: every request for the customer must be attributed with the profile's ID.

**Line 3.** Send the guide "Apply from a vendor's link" first, so the customer can collect what the application asks for, and create the link when they're ready. Our usual contact may be the wrong person, since only an admin of the customer's Anthropic organization can apply. A customer with no organization creates one from the link. One that Anthropic already approved links the user profile and skips a second application.

**Line 4.** Replace this. If the profile ID is correct, confirm that we accepted the Platform Zero Data Retention terms and that the organization is set to **Customer use**. Access can take a few minutes. A persistent error goes to our account team.